A platform engineer is reading through a security-scanning plugin before her team adopts it, and she wants to know which agent writes the final summary that developers will read and what instructions it follows. In the Claude Security plugin for Claude Code, found at `plugins/claude-security` in the GitHub repository anthropics/claude-plugins-official, the answer is in `skills/claude-security/specs/report-spec.md`. That report spec is addressed to the Security Lead, the agent that assembles a report from the workflow's findings. The Security Lead writes `CLAUDE-SECURITY-RESULTS.md` as the delivery step of the scan job. A comment at the top of the spec also sets when it should be read: "Load this file only when a scan reaches delivery." The engineer can therefore treat it as the instructions for the last step of a scan.